**Q: Once I have a Zoom recording's `download_url`, I can just fetch it like any public link, correct?**

That assumption is one of the mistakes that the Zoom plugin's recording pipeline example calls out. The example, part of the partner-built Zoom plugin in Anthropic's `knowledge-work-plugins` repository, says to download recording files using authenticated requests, because `download_url` often requires an Authorization header. Among its common pitfalls, the first one listed is "Following `download_url` without attaching a bearer token." A bearer token is the access credential that a request carries in its Authorization header. The example's word is "often", so it does not claim that every link needs the header, but its download step calls for authenticated requests.